The channel-takedown parallel path is a part of the ip-legal `cease-desist` skill in Anthropic's claude-for-legal repository that applies to marketplace infringement. It is triggered when the accused conduct is on a marketplace: Amazon, Etsy, eBay, Alibaba, TikTok Shop, AliExpress, Walmart Marketplace or Shopify-hosted storefronts. Claude is told to flag the platform's brand-protection or IP-infringement reporting path as a faster, cheaper parallel track that needs neither a cease-and-desist letter nor litigation.